**Q: If a break in the Anthropic Terraform provider is small and clearly deliberate, the reviewer can flag it as a nit, right?**

No. REVIEW.md in the anthropics/terraform-provider-anthropic repository tells the reviewer to report each breaking change as a blocking finding at the highest severity available, which is Important, fix before merge. A break is never reported as a nit. Each break gets its own finding, whatever the version number says and however intentional the change looks. The only exceptions are two allowed cases that the file defines: an error moved from apply to plan, and a break that comes with a state migration. Each case has conditions, and the pull request has to show that they hold.